A print shop has a quoting server and a press-schedule server, both speaking MCP (Model Context Protocol) on an internal network. The developer has begun sketching a small dispatcher that would inspect each call from Claude and guess which server it was meant for.

That sorting is already the job of the proxy in MCP tunnels on Claude Platform (research preview, request access first). The proxy is Anthropic's routing container, run inside the shop's network. Every private server behind it is an upstream MCP server, also called a routed or tunneled MCP server, and each is exposed as one subdomain under the shop's tunnel domain.

Quoting gets one subdomain and the press schedule gets another. When a request arrives, the proxy reads its hostname and sends it to the matching upstream, after validating that the upstream IP is within an allowed range.